Lists of model names and prefix checks stop being accurate when the next model launches, and they miss the spellings used on Bedrock, Vertex and Foundry as well as custom deployment names. Code that needs to know whether a capability applies should therefore take an explicit option, or just send the request. The accepted precedents for matching on model IDs are exact-match tables copied verbatim from the other SDKs, namely the thinking-enabled deprecation warning and the non-streaming token limits. This guidance appears in CLAUDE.md, the contributor guide for the Anthropic SDK for C#.